Step 2A.2, the Pathway Decision in Anthropic's Clinical Trial Protocol skill (repository anthropics/healthcare), handles a Class I device by checking its exemption status first. If the device is exempt, Claude proceeds directly to Step 3, the FDA Guidance Search. If the device is not exempt, Claude executes the 510(k) Research Track, numbered Step 2A.3b, which searches for predicate devices.